Before a quarterly review, an organization owner named Glenn needed to know how many seats were taken, who had which access, and which setup steps remained. He had started copying figures from several Claude for Government admin pages into a spreadsheet.

Ask Claude, the question panel in the Claude for Government admin portal, can read that data for him. When a question calls for more than his role and the organization's name and saved settings, Claude reads the open organization's:

- members and their access
- seat tiers and their names
- seats, usage, limits, and credits
- **Readiness** steps

Glenn can ask, for example, which **Readiness** steps are left. One exception matters: while the **Organization Analytics connector** setting is off and locked at the tenant level, Claude isn't given usage or credit reports. Claude only reads this data and can't change it.